Sofia, a part-time student, keeps all her notes in a folder on her laptop and has no cloud storage account linked to anything. She worries that a study assistant will be half-broken without one.

The law-student plugin from Anthropic's claude-for-legal repository can work with document storage, specifically Google Drive, SharePoint, Box and Dropbox, to save outlines, flashcard decks and notes. It reaches these through connectors, and its setup interview, `/law-student:cold-start-interview`, checks which ones a user has.

None is required. The skill states that "Every feature works with local file access alone." Where a feature would use a connector that is missing, it falls back to a manual alternative instead of failing silently. For Sofia, that means pasting a document into the conversation where a connected user would have it pulled from storage.